# How to give your team a Claude Code reviewer subagent through Git

A subagent is an agent that Claude Code delegates a task to. These steps define a custom one that preloads two skills, and then share both the subagent and the skills with a team. Sharing works through Git because a project's `.claude` directory contains its agents, hooks, skills and settings, all under version control.

1. **Add the skills first.** Confirm that `accessibility-audit` and `performance-check` exist in `.claude/skills` before the subagent refers to them.

2. **Create the agent file.** Add a markdown file in `.claude/agents`. Write it yourself or ask Claude to create it. The `/agents` wizard was removed in Claude Code v2.1.198.

3. **Fill in the YAML frontmatter.** The `skills` field names the skills to load:

```yaml
---
name: frontend-security-accessibility-reviewer
description: "Use this agent when you need to review frontend code for accessibility..."
tools: Bash, Glob, Grep, Read, WebFetch, WebSearch, Skill
model: sonnet
color: blue
skills: accessibility-audit, performance-check
---
```

   If a suitable agent file already exists, add the `skills` line to it instead of creating a new subagent.

4. **Restart if needed.** When `.claude/agents` did not exist at the start of your session, restart Claude Code so that it loads the new subagent.

5. **Delegate a review.** Both listed skills are loaded in full as the subagent starts. This differs from the main conversation, where skills load on demand.

6. **Commit and push.** Teammates who clone the repository get the skills in `.claude/skills` automatically, with no separate installation. Those who already have a clone receive the files, and any later updates, on their next pull.